**`dir/**` in hook `if:` conditions**

`dir/**` is a single-segment path pattern that can appear in the `if:` condition of a Claude Code hook. Version 2.1.214 changed it to match only `<cwd>/dir`, the `dir` directory directly under the current working directory. Matching at any depth now takes a different spelling:

```
dir/**       matches only <cwd>/dir
**/dir/**    matches at any depth
```

The change did not extend to `deny`/`ask` permission rules, which kept their any-depth match.